**Brand new to Claude here. Where is the button for attaching a file to my message?**

Look at the lower left corner of the chat box, where you'll find a "+" button. Uploading a file to Claude from there takes four steps:

1. Click the "+" button.
2. In the menu that opens, select "Add files or photos."
3. Pick the files you want from your device.
4. Click "Open" to attach them.

That menu entry covers both documents, such as a PDF or DOCX, and images, such as a PNG or JPEG. You can choose more than one file, up to a limit of 20 files per chat.